Besides clarifying ambiguous terms, the Entity Disambiguation section in the data-context-extractor skill's template (Anthropic's data plugin, anthropics/knowledge-work-plugins) records relationships, giving a relationship type and a join key for each pair of entities. Business Terminology follows as a table of Term, Definition and Notes, where Notes holds context or gotchas and acronyms get their full names.

```markdown
- [ENTITY_1] → [ENTITY_2]: [RELATIONSHIP_TYPE] (join on [JOIN_KEY])

| Term | Definition | Notes |
|---|---|---|
| [TERM_1] | [DEFINITION] | [CONTEXT/GOTCHA] |
| [ACRONYM] | [FULL_NAME] - [EXPLANATION] | |
```